At a regional brewery, agents draft keg orders whenever a bar's ordering app calls in. One agent was frozen last week for ordering wildly, and the database now has to go back to an older backup. The developer's checklist has one line: "take the ordering app offline."

A self-hosted Claude Managed Agents restore undoes pauses made after the backup, so three things have to be stopped beforehand:

1. The brewery's own workers.
2. The applications that call the server, such as the ordering app.
3. What starts sandboxes. On Docker Compose, that means stopping the `sandbox` service. On Kubernetes, it means scaling each `cma-dispatcher` Deployment to 0.

Kubernetes has a catch. Scaling the dispatcher down leaves existing pods running, so each sandbox that the developer suspects must be stopped separately. If a tool such as Argo CD manages the deployment, its automated sync is turned off too.